**How long does Claude Code cache Bedrock credentials from awsCredentialExport?**

*We use Amazon Bedrock with `awsCredentialExport`. I've always planned around a one-hour cache. Is that number still right?*

No, the fixed hour was replaced. Claude Code 2.1.176 (June 12, 2026) improved Bedrock credential caching so that credentials from `awsCredentialExport` are cached until their `Expiration` value instead of for a fixed 1 hour. The cache lifetime therefore depends on the expiration carried by the credentials themselves. If you are on 2.1.176 or later, plan around `Expiration` rather than the one-hour figure, which describes earlier versions. Run `claude --version` to confirm which behavior your installation has.